# How to Hand Claude a Long Task and Keep Control

These steps draw on the capabilities Anthropic lists in its Claude product overview.

1. **Decide the size of the job.** Claude handles quick questions, and it also accepts long, complex tasks that continue after you close your laptop. Several tasks can run at the same time.

2. **State the request.** Type it, or use voice and talk to Claude instead.

3. **Choose what Claude can reach.** The options are web search for current information, the apps you connect (interactive MCP apps among them), the files and folders on your desktop, and the browser, through either Claude in Chrome or the built-in browser. Computer use, in which Claude sees and uses your screen, is also available but is in beta. Anthropic says Claude is designed to work in the folders and tools you allow.

4. **Turn on permissions settings if you want a checkpoint.** With them on, Claude shows its plan and waits for your approval. You can redirect the work or stop it anytime. By default, Claude asks before it permanently deletes files.

5. **Review the result.** In Word and Excel, look for tracked edits or highlighted cells, which mark what Claude changed. According to Anthropic, Claude also cites its sources, and it asks before it acts if that is your preference.

6. **Schedule repeat work.** If the job recurs, set it up as a scheduled task, and Claude runs it again on the schedule you pick.